**The `input` of a tool search call**

The `input` object of a tool search `server_tool_use` block in the Claude API holds the search that Claude issued. Its field is `pattern` for the regex variant and `query` for the BM25 variant. It might also include `limit`, an optional integer from 1 to 10,000 that caps how many matching tools the search returns, with a default of 5. Both variants run on Claude 4.5 and later models. This JSON shows a regex search capped at 10:

```json
{
  "type": "server_tool_use",
  "id": "srvtoolu_01ABC123",
  "name": "tool_search_tool_regex",
  "input": { "pattern": "weather", "limit": 10 }
}
```